Overnight, a PHP agent crawls a publisher's back catalogue and fixes broken links, using the Anthropic SDK tool runner. It works under a task budget, configured in `outputConfig.taskBudget`, and the developer fills in the `remaining` value herself. Ordinary turns succeed. The first call to `compactBeforeNextTurn()` ends in a 400 error.

That method triggers on-demand compaction, the beta feature (header `compact-2026-09-04`) in which Claude summarizes the conversation on request. The runner assembles the compaction request from its own parameters, and it passes the task budget along without changes. With `remaining` set, the compaction request returns a 400.

The fix is to leave `outputConfig.taskBudget.remaining` unset on a runner that compacts. Java uses that same name. In C# and Go it is `OutputConfig.TaskBudget.Remaining`, and in the other SDKs it is `output_config.task_budget.remaining`.